Shortened session length in a Claude Enterprise organization offers four durations in its dropdown: 1 day, 7 days, 14 days, or 28 days. The selected value becomes the maximum session length for all users in the organization, and they need to sign in again when it has passed, even if they have been actively using Claude. Console accounts have a different list of durations.